**A task budget the backup model won't take**

A database-migration agent runs claude-opus-5-5 on the Claude API with `output_config.task_budget` set. A step is refused, and the chosen fallback model rejects that value.

Whether the token is still usable depends on the beta that the refused request carried. In fallback credit (beta), a retry redeems a refusal's token, and its fields normally must match. A token from a request with `server-side-fallback-2026-07-01` relaxes this: the retry can leave out `thinking`, `output_config.effort` or `output_config.task_budget` when the fallback model rejects the value. Delete the field entirely, and don't put a different value in its place.

With a token from any other beta, a rejected setting leaves no valid retry, apart from effort and speed. The agent then retries without the token. Note that `server-side-fallback-2026-07-01` returns a 400 error on Amazon Bedrock and Claude Models on Google Cloud (Google managed).